**Store `delete` method names by SDK language**

The store-level `delete` operation in Claude Managed Agents permanently removes a memory store (beta), and all of its memories and versions go with it. It maps to `DELETE /v1/memory_stores/{memory_store_id}`, and each client spells it in its own way:

| Client | Call |
| --- | --- |
| Python, Ruby | `client.beta.memory_stores.delete()` |
| TypeScript | `client.beta.memoryStores.delete()` |
| Go, C# | `client.Beta.MemoryStores.Delete()` |
| Java | `client.beta().memoryStores().delete()` |
| PHP | `$client->beta->memoryStores->delete()` |
| Rust | `client.beta().memory_stores().delete()` |
| CLI | `ant beta:memory-stores delete` |